**Getting started with the Claude API in Go**

Anthropic's Go SDK covers the Claude API itself and also offers tool use, in beta, through a type named `BetaToolRunner`. The Agent SDK is a different product and is not yet available for Go, so a Go project should be planned around the first two capabilities.

Adding the SDK to a module takes one command:

```bash
go get github.com/anthropics/anthropic-sdk-go/v2
```

Two import paths matter from the first line of code. The root path supplies the package called `anthropic`, which holds the client and the request types. The `option` subpackage supplies the functions that configure a client, among them `WithAPIKey` and `WithHeader`.

```go
import (
    "github.com/anthropics/anthropic-sdk-go/v2"
    "github.com/anthropics/anthropic-sdk-go/v2/option"
)
```

Both paths contain the `/v2` segment, matching the path given to `go get`.

The simplest client needs no options at all:

```go
client := anthropic.NewClient()
```

Called with an empty argument list, `NewClient` finds its credentials in the environment. It can use the `ANTHROPIC_API_KEY` variable, the `ANTHROPIC_AUTH_TOKEN` variable, or a profile created by running `ant auth login`. For local development this form is preferred, and it keeps the key out of the program text. A program that builds its client this way has no call into the `option` package, so that second import is only needed once the client takes options.